**Mods and calls blocked by Claude Code hooks**

A mod in Claude Code can approve a call that a `PreToolUse` hook (a hook that fires before a tool executes) blocked. This applies when the machine lacks both managed settings and a `managed-mcp.json` file, and the session doesn't use `/login` credentials for a Team or Enterprise plan. A session running on an API key or a long-lived `CLAUDE_CODE_OAUTH_TOKEN` isn't using that login, even when the login is stored. In plan mode, the mod can approve such a blocked call only when it is read-only, which excludes file edits.